# Administration and reporting in the Anthropic C# SDK, versions 13.21.0 to 13.25.0

Between 2026-12-14 and 2026-12-22, the Anthropic C# SDK widened what a program can manage and measure for an organization.

Key management changed twice. Version 13.21.0 (2026-12-14) made it possible to list Admin API keys and to read, update and delete them. It also introduced the `key_type` field and let callers narrow the API key list by type and by principal. A week later, 13.24.0 (2026-12-21) removed the endpoint that deletes Admin API keys, so deletion code written against 13.21.0 has no endpoint to call in the later version.

Workspaces received one new setting value. From 13.23.0 (2026-12-18), the `safeguards_storage` field includes `none`, which is for zero data retention.

Reporting grew in several steps. The usage and cost reports took on chat and session tags in 13.21.0, and their product filter gained Claude Meetings in that release and Claude Science in 13.23.0. Organization plugin analytics began to include plugin IDs in 13.22.0 (2026-12-16). Version 13.23.0 contributed two more measures: counts of connector file uploads and downloads in user analytics, and each user's tagged request count in the analytics users report.

Claude Tag Bundles bracket the period. Read-only repositories came to them in 13.21.0. Support for creating and renaming Bundles, and for Bundle credentials and domains, arrived in 13.25.0 (2026-12-22). A C# program that creates Bundles therefore needs 13.25.0, while one that only filters cost reports by Claude Meetings can use 13.21.0.